After weeks of drafting, a QA lead has a list of automated conditions for agent-written changes to a ticketing platform. She can't tell whether the list is finished or only long.

Anthropic's guide "How to prepare for AI-driven code modernization projects" offers a check. Her list is the certificate, the conditions every modernization change must meet. A good test of the finished certificate is whether the people who helped shape it, meaning the reviewers, developers, user groups and business leads, would be comfortable merging on the certificate's evidence alone. She can put that question to them directly.

The answer affects the next step. The promotion policy is the tiered review path that sets how deeply humans review each change. According to the guide, if these people see their own bar in the certificate, the promotion policy can be lighter.